Fewer than 10 seed documents, meaning files uploaded by the supervising attorney, leave a law clinic with a thin precedent bank, and Anthropic's legal-clinic plugin wants students told about it. In a single line, Claude is to report the low count, advise the student to lean harder on primary sources, and ask the student to flag what is missing for the supervisor. The `research-start` skill calls for this note whenever the clinic's configuration has the `LIMITED DATA` flag set under `## Seed documents`.